Virtual drug screening, better target identification, and improved design and optimization of compounds are needs at pharmaceutical and biotech companies. Faster report generation, faster assessment, de-risking and validation of targets, and a more streamlined drug development pipeline belong on the same list. Claude supports this work through ToolUniverse, an integration delivered to the Claude Desktop App in the form of a desktop extension.